**Q: Auto-updates for Claude Desktop on 3P: which hosts?**

Three hosts, needed while `disableAutoUpdates` is `false` in Claude Desktop on third-party (3P):

| Host | Purpose |
| - | - |
| `claude.ai` | Update feed |
| `api.anthropic.com` | Update feed, including on Linux |
| `downloads.claude.ai` | Update binaries |

Allow them by hostname on the perimeter firewall, the corporate network boundary that decides what a device can reach. The traffic is HTTPS on port 443. One setting changes this list: when `updateViaUpdatesHost` is `true`, the app reads the update feed from `releases.claude.com` in place of `api.anthropic.com`, while the binaries keep coming from `downloads.claude.ai`.